The Reviewer in Claude Science in Claude can be run in two ways. You can start it yourself from the chat's activity panel, or you can turn on auto-review. Be aware that auto-review draws down your usage faster. In the old Claude Science desktop app, now closed, the Reviewer ran by itself after responses, with the exception of the Pro plan.